Whenever a story breaks, a newsroom tool sends nine Claude API requests at the same instant, one per target language, each opening with the same long style guide. The guide carries a `cache_control` marker and the bytes are identical, yet the bill shows nine full-price requests.

Timing explains it. Prompt caching stores a processed prefix so later requests can reuse it, but an entry becomes readable only once the first response begins streaming. Nine requests launched together are all still writing, so none can read what the others are producing. The same holds for any N parallel requests with identical prefixes: all of them pay full price.

The remedy is to stagger the launch: send one translation, wait for its first streamed token, then release the other eight.